**Q: I've got a `Read(./notes.txt)` deny rule, and I thought Claude Code's `/ship` scans for secrets anyway. So my API token in that file is safe from being committed, right?**

It is not safe on either count. `/ship` checks only file names, such as `.env`, and doesn't look at what the files contain, so a token inside `notes.txt` isn't caught by that check. A deny rule like `Read(./notes.txt)` also doesn't keep the file out of the commit that `/ship` makes.

Look inside your files for secrets yourself before you run the command. To leave this file out of the pull request, stash it first:

```bash
git stash push -u -- notes.txt
```